To let Claude build spreadsheets, presentations and documents on the web or in Claude Desktop, a Free, Pro, Max or Ultra user opens Settings > Capabilities and switches on one toggle. Its label is Create and edit files in the updated Settings layout and Code execution and file creation otherwise. If Claude also needs to reach external data sources, the user turns on Allow network egress as well.